Savings of 15-20 hours each week and revenue gains of 15-40% are figures that active Instagram creators reported in an Anthropic customer case study. The hours cover both producing content and managing DMs (direct messages), while the added revenue was attributed to posting consistently and answering leads faster. These creators use ChatPlace, a Claude-based AI growth platform.